Aisha has two files for the study-helper bot she is building on the Claude API: one with a prompt template and one with a list of test questions. She is unsure how they come together into something she can score.

This is the third step of a prompt evaluation workflow, feeding the dataset through Claude. She takes each question from her eval dataset, the list of sample inputs, and merges it with the template to form a complete prompt. With a template that opens with "Please answer the user's question:", the question "What's 2+2?" becomes:

```
Please answer the user's question:
What's 2+2?
```

She then sends each complete prompt to Claude and collects the response, which here might be "2 + 2 = 4". The question and answer pairs are what the next step, grading, evaluates.